Yoni Assia, etoro's founder and CEO, began running his own fleet of Claude agents in January, and a bottleneck appeared soon afterward, according to Anthropic's case study. Non-developers at etoro who used the same agents were shipping working prototypes faster than the engineering team could review them. From then on, the difficult task was converting those ideas into reviewed, compliant product at the pace etoro's 2026 plan required.